**Claude Sonnet 5.5 with `between_tools` refuses an effort change**

A Claude Sonnet 5.5 request that sets `thinking: {"type": "between_tools"}` and includes an effort-changing `system` message gets a 400, with an error stating that effort cannot change when thinking is disabled. Claude Opus 5 and Claude Haiku 5.5 hit the same error under `thinking: {"type": "disabled"}`. Switching to `thinking: {"type": "adaptive"}` resolves it, and so does omitting `thinking`, which C# and Go spell `Thinking`. The restriction applies to per-message effort, the Claude API beta for changing effort mid-conversation.